**How do I turn off Security Center, and does it affect the API?**

*I'm an Owner and want to switch off the Security posture page in claude.ai for a while. Where's the control? We also have a script that calls the Compliance API's Security posture endpoint, which I figure keeps working.*

The control is named **Turn off Security Center**. Find the page's header row and open the actions menu at the end of it.

Your script will be affected, though. Once the page is off, the Compliance API's Security posture endpoint responds with 404 for your organization, and it keeps doing so until the page is turned on again. Plan for your script to receive that 404 during the whole period.